**A reviewer clicks "approve" on a custom tool call in our C# dashboard. At what moment should the tool actually run under Claude Managed Agents?**

Later than the click. For a custom tool call with permission `"ask"` in Claude Managed Agents (beta), save the approved call under `call.ID` and send the confirmation. The server echoes it back as a `BetaManagedAgentsUserToolConfirmationEvent`. Run the tool when that echo has a `ProcessedAt` value and its `Result` is `"allow"`. An echo without `ProcessedAt` is only queued and can still be dropped.

```csharp
Dictionary<string, BetaManagedAgentsAgentCustomToolUseEvent> approved = [];

// on approval, before sending the confirmation
approved[call.ID] = call;

// in the switch on e.Value
case BetaManagedAgentsUserToolConfirmationEvent echo when echo.ProcessedAt != null:
    if (approved.Remove(echo.ToolUseID, out var confirmed) && echo.Result == "allow")
        await Run(confirmed);
    break;
```

`Run` is your method that executes the tool and sends its result.